A CTO weighing an upgrade wants a real company's results rather than a vendor estimate. Did anyone finish work in fewer steps, and did the hard problems get solved?

Anthropic cites Zeta Labs. Comparing Claude Opus 5.5 with Claude Opus 5, Zeta Labs saw fewer turns and fewer tool calls per task, at nearly half the cost, with twice as many of its hardest tasks completed. Anthropic used the result in its article on Opus 5.5 and context-heavy coding sessions to illustrate that Opus 5.5 can need fewer turns than other models for the same task. It attached a caution directly afterward: this won't hold for every task. The CTO can treat the Zeta Labs numbers as one company's experience, not a guarantee for her own workload.